A Claude subscriber who wants to put Claude inside an app or agent of their own, through the Claude API, may already have credit for it. If the subscription is Max, Ultra, or Team (a discounted Team plan counts), it comes with a recurring allowance for the Claude Platform called monthly API credits. Someone on Free, Pro, or Enterprise gets no such allowance, because those plans aren't eligible.